# Decision guide: ship the server's code or install it from npm?

A local MCP server in a plugin for the Claude plugin directory can come inside the plugin or from npm.

**Ship the code to avoid an install.** Include it as source or as a bundled file, and not as `node_modules`. Start it with plain arguments, such as `node ${CLAUDE_PLUGIN_ROOT}/server.js`, where Claude Code sets the variable to the plugin's installation directory. A shell or an `npm run` script earns a reviewer hold, **MCP server command wasn’t read**.

**Run an exact npm version without a lockfile** if the organization has Verified status and the package runs from an MCP or LSP server's own `command`. The warning **Installs code in a way the directory can’t check** may appear, and submitting with it is allowed.

**Add a lockfile** in the root of the plugin folder for the recommended setup. Two of its rules can decide the choice:

- *Dependencies.* No package may bundle others or ship its own lockfile (`bundleDependencies` or `hasShrinkwrap` in its entry); pin a version without them, or ship the code. Install scripts are also out, except for `core-js` 2.6.12, `core-js-pure` 3.26.0, `esbuild` 0.18.20, `fsevents` 2.3.2, `protobufjs` 7.2.5 and `sharp` 0.33.5, or later stable versions, with their optional packages in the lockfile.
- *Tools.* Skills and commands may list only Read, Grep, Glob and LS in `allowed-tools`. Anything more blocks with **Pre-approved tools are limited beside a dependency install**.

**A custom package source rules out launchers.** An `.npmrc`, `bunfig.toml` or `uv.toml` that sets a registry, index, proxy or other source blocks beside a launcher such as `npx`. Beside a package install it is held as **Install may use a custom registry or package source**.